**Q: Someone finds my connector in Claude but has no account with us yet. Can they sign up without filling in our registration form?**

They can, with Sign in with Claude (beta) set up for your connector. When a person adds the connector from its listing, or from a suggestion in a chat, Claude shows a dialog box offering **Continue with Claude**.

From there your connector's authorization server, the component that handles its login, signs the person in with Claude and creates their account. They then land back in Claude with the connector already connected. Anthropic has to turn the dialog box on for your listing first, at your request.